**Q: If I set `betas` on the `anthropic_beta_organization_webhook` data source, it overrides the header, so I need to list the webhooks beta myself. Correct?**

No, `betas` adds to the header and replaces nothing. In the Anthropic Terraform provider, this data source always sends `webhooks-2026-10-07` in the `anthropic-beta` header, whether or not you set the argument. `betas` is an optional List of String, and its values are sent in addition to two things: `webhooks-2026-10-07` and the `betas` set on the provider itself. You therefore do not have to list `webhooks-2026-10-07`, and you can leave `betas` out when you have no further values to send.